`limit` is an optional query parameter of List Session Resources (`GET /v1/sessions/{session_id}/resources`), a beta Claude API endpoint for Managed Agents sessions. It is a number in int32 format and sets the maximum number of resources returned per page. The highest allowed value is 1000. A request that omits `limit` receives all of the session's resources.